Finding out where a contracts team's pain sits is the final job of Part 1 in the onboarding interview for Anthropic's commercial-legal plugin. Two questions do it. One is "What's the thing that lands on your desk that makes you groan?" The other asks whether the real bottleneck is review time, negotiation cycles or chasing approvals. Both are asked as the team portion ends, under "What hurts right now?", in the cold-start-interview skill of the claude-for-legal repository.